Two friends run a hiking-route planner on Claude Haiku 5.5 with no test suite, eval or outcome checks for its model calls. They know the app rewrites earlier turns, which breaks the preserved-thinking check (a replayed `thinking` block must match the conversation before it), but they feel unable to touch anything without a score to compare.

The migration can go ahead, with the missing eval stated prominently in its report. The count of dropped thinking blocks is itself a measurement, and every fix that removes an edit to the history is safe to propose. A minimal eval becomes the next step only for the three kinds of fix that change behavior: a new compaction scheme, dropping thinking at a boundary, and changing what Claude is told or trusts, such as sending fewer reminders.